**I want to look through the memory store my dream produced. Can I reuse the dreaming header for that request?**

Use the memory header instead. The output of a Claude Managed Agents dream (a research preview job that reorganizes an agent's memory) is an ordinary memory store in your workspace, and memory store calls go out with `agent-memory-2026-07-22`. Three kinds of call appear around a dream, each with a different beta header:

| What you're calling | Beta header |
| --- | --- |
| Memory stores | `agent-memory-2026-07-22` |
| Dream endpoints | `dreaming-2026-04-21` |
| Sessions | `managed-agents-2026-04-01` |

Reviewing, archiving or deleting the output store through the Memory Stores API falls in the first row. This mapping matters for hand-built HTTP requests; the SDK sets the matching header itself.